# Test plan for a computer use batch executor

These cases check Python code that executes Claude's calls from the `computer_toolset_20260801` toolset (Messages API). A batch is a response containing several `tool_use` blocks. The fixture is a three-block batch: `left_click`, `type`, `screenshot`. Our function `run_batch(blocks)` returns a list of `tool_result` dictionaries.

**Case 1: ordering.** Record each executed action and assert that the sequence matches the order in `content`. Order matters because later steps usually build on earlier ones; typed text lands in whichever element the click focused.

**Case 2: toolset label.** The API refuses a member result that lacks `toolset_name`, and also one whose toolset differs from that of its `tool_use` block.

```python
for result in run_batch(blocks):
    assert result["toolset_name"] == "computer"
```

**Case 3: content types.** The `screenshot` result must hold an `image` block, for example one with a `base64` source and `media_type` of `image/png`. The same applies to `zoom`. Results for `left_click` and `type` pass with brief text such as `OK`. A separate fixture confirms that `cursor_position` reports its coordinates as text.

**Case 4: failure in the middle.** Force `type` to fail. The executor must halt there, so no screenshot is taken, yet three results still come back. The click keeps its normal result, the `type` result has `is_error` set to true with a text description of the problem, and the skipped block gets the fixed halt text:

```python
HALT = "Not executed: an earlier computer action in this turn failed."
click, typed, shot = run_batch(blocks)
assert typed["is_error"] is True
assert shot["is_error"] is True
assert shot["content"] == HALT
```

Compare the string exactly. Do not reuse this assertion for the browser use tool, which has a halt text of its own. With these three results, Claude can tell success, failure and skip apart and replan on its next turn.